**How do I look up one specific spending cap for our org through the Claude API? I already have its ID.**

Use the Get Spend Limit endpoint, which is part of the Claude API's beta organization API. It retrieves a single spend limit by its ID:

```
GET /v1/organizations/spend_limits/{spend_limit_id}
```

Replace `{spend_limit_id}` with the ID you have and send the request to `https://api.anthropic.com`. A successful call returns HTTP 200 with a `BetaSpendLimit` object, which describes one configured cap on metered spend for one scope and one period. Since the request names exactly one ID, the response covers that one limit.